# Worked example: pitching a project idea to the scientific-problem-selection skill

Suppose a researcher has installed Anthropic's bio-research plugin (from the `anthropics/knowledge-work-plugins` repository) and types, "I have an idea for a project." That sentence is one of the typical requests listed in the description of the plugin's scientific-problem-selection skill, alongside "I'm stuck on my research", "help me evaluate this project", "what should I work on" and "I need strategic advice about my research". Pitching a new research idea is among the uses the description names.

**Step 1.** The researcher chooses to pitch an idea, and the skill has Claude ask: "Tell me the short version of your idea (1-2 sentences)."

**Step 2.** Claude's instructed reply is a brief summary that notes the general area of research and restates the idea so that its kernel stands out.

**Step 3.** Four details are requested next. The researcher may answer briefly or say where they are unsure:

1. What exactly they want to do
2. How they currently plan to do it
3. Why it will be a big deal if it works
4. What they think the major risks are

**Step 4.** The pitch then moves through four modules, each backed by a file of detailed guidance in the skill's `references/` folder:

| Module | Job | File |
|---|---|---|
| Skill 1: Intuition Pumps | Refine and strengthen the idea | `01-intuition-pumps.md` |
| Skill 2: Risk Assessment | Identify and manage project risks | `02-risk-assessment.md` |
| Skill 3: Optimization Function | Define success metrics | `03-optimization-function.md` |
| Skill 4: Parameter Strategy | Determine what to fix vs. keep flexible | `04-parameter-strategy.md` |